# Decision guide: OAuth and the connector for a tunneled MCP server in Claude Enterprise

Routes on a Claude Enterprise MCP tunnel are meant for two kinds of target: MCP servers that require OAuth, and their authorization server when sign-in needs it. Where the authorization server sits decides how the MCP server's connector gets added in claude.ai.

**First question: is the authorization server inside your network, or does its source-IP allowlist block Anthropic?**

If neither is true, it needs no route for OAuth sign-in, and an Owner follows the standard connector steps. If either is true, it needs a route on the tunnel, and one of three cases applies.

| State of the authorization server | What to do |
| --- | --- |
| It has no route on the tunnel | Set up OAuth sign-in instead of the standard steps. |
| It has a route, without split metadata | Set the Tunnel OAuth configuration instead of the standard steps. |
| It has a route and split metadata | Run the check below, then use the standard steps. |

**The check for the third case.** Open the MCP server's `/.well-known/oauth-protected-resource` document and read `authorization_servers`. The hostname of the authorization server's route has to be listed there, or sign-in can fail. Edit the document if the hostname is missing.

**The standard steps.** Hand an Owner or Primary Owner the connector URL, the authentication settings to choose, and any OAuth client ID. The Owner opens **Organization settings > Connectors**, clicks **Add** or **Add connector**, and picks the custom connector option, choosing **Web** if asked for a type. After entering the URL, name, and authentication settings, the Owner leaves **Tunnel OAuth configuration** off and clicks **Add**. A tool call through the tunnel confirms that the route works.